An operations engineer wants to connect his terminal coding assistant to Slack through an MCP server. The server does not let a client register itself on the fly for sign-in, so he needs a way to supply credentials he already has.

Claude Code 2.1.30 added pre-configured OAuth client credentials for this case. They are meant for MCP servers that don't support Dynamic Client Registration, the OAuth mechanism through which a client registers itself, and Slack is the example that Anthropic's changelog names.

He supplies the credentials when adding the server. The command is `claude mcp add`, and the two flags to use with it are `--client-id` and `--client-secret`. The first carries the OAuth client ID and the second is for the client secret.